The minimum needed to finish Claude Tag on-call setup (Team and Enterprise plans) is telling Claude where to work, by adding either a Slack channel or a channel-name prefix. Once that is in place, the **Done** button at the top of the page exits setup. Other tasks, including connecting monitoring and alerting tools and granting repositories, are presented too but aren't required. These tasks appear at `claude.ai/oncall` as setup cards for the organization's shared on-call.